An events company already captures live media from its Zoom meetings, and its developer is now adding webinars plus an app built on Zoom's Video SDK. He wonders whether each product needs its own identifier when signing the connection.

For Zoom RTMS, the WebSocket protocol that streams that media, the HMAC-SHA256 signature covers the client ID, an ID value and the stream ID. The Zoom Plugin's RTMS connection reference (in Anthropic's knowledge-work-plugins repository) says meetings use `meeting_uuid` as the ID value. Webinars also use `meeting_uuid`, not `webinar_uuid`, which is the trap the reference calls out. Video SDK uses `session_id`. One line therefore picks the correct ID from any product's webhook payload:

```javascript
const idValue = payload.meeting_uuid || payload.session_id;
```

He passes `idValue` into the same signing function for all three products.